A DevOps engineer drives Claude Code from a script with nobody at the keyboard. He wants slow builds handed to the build server while Claude continues with other steps, as happens in his interactive terminal.

That hand-off is an MCP task, a long job that a Model Context Protocol (MCP) server runs itself (Claude Code v2.1.304 or later). Without an interactive session, only an Agent SDK session or a `claude -p` run reading `--input-format stream-json` qualifies, and three variables must line up:

- `CLAUDE_AUTO_BACKGROUND_TASKS` is `1`
- `CLAUDE_CODE_DISABLE_MCP_TASK_BACKGROUND` is not `1`
- `CLAUDE_CODE_MCP_AUTO_BACKGROUND_MS` is not `0`

To receive the result, his script keeps the session's input open until the task ends. The server must support tasks and still decides on each call. If feature-flag fetching is off, an interactive terminal session is required instead.